**We're about to drop the old beta header from our PHP Files API calls to Claude. Will that change what comes back about expiry?**

Yes, for files that have no expiry. The beta header decides whether `expiresAt`, the field holding a file's expiry time, appears in the Claude Files API response:

- Requests that still send `files-api-2025-04-14` get `expiresAt` back only when an expiry was set.
- Calls through `$client->files` in the Anthropic PHP SDK with no beta header return `expiresAt` as `null` when the file has no expiry.

After the switch, which needs SDK 0.43.0 or later, treat `null` as "no expiry" and read the value null-safely:

```php
echo $file->expiresAt?->format(DATE_ATOM), "\n";
```

Here `$file` is the object returned by `$client->files->upload()`.